**`usage.service_tier`**

`service_tier` belongs to the `usage` object, the billing and rate-limit data that the Claude Messages API (`POST /v1/messages`) returns in a Message. It states which tier the request used. Three string values are possible: `"standard"`, `"priority"` and `"batch"`. The field is also allowed to be null, so a program that reads it has four cases to handle rather than three.